Kofi is building a desktop AI application and has hard-coded the names of the functions that each connected server offers. He would prefer to ask a server what it can do and then tell it to run something.

The Model Context Protocol (MCP) has two protocol operations for tools, the functions that a model calls and an MCP server runs:

| Method | Purpose | Returns |
| - | - | - |
| `tools/list` | Discover the available tools | An array of tool definitions with schemas |
| `tools/call` | Execute one specific tool | The tool execution result |

Kofi can drop his hard-coded list. His application sends `tools/list` to learn which tools exist and what their schemas look like. When the model decides to use one, such as a `searchFlights` tool, the application sends `tools/call` to the server and receives the result.